A recent nonconformance report (NCR), a recent 8D or corrective action report, inspection records or first article inspection (FAI) reports, and either a quality manual or an ISO / AS9100 / IATF certificate are the quality documents worth gathering before setting up Claude for Manufacturing. On the operations side, the useful files are a production or MES export, the maintenance system's (CMMS) history or work-order dump, a register of assets or equipment, and any historian or sensor export. These make up the "Quality" and "Production and maintenance data" groups of the intake list in the plugin's `onboarding` skill.